# Zoom MCP Server and Zoom Docs MCP Server Compared

The partner-built Zoom plugin for Claude, in Anthropic's knowledge-work-plugins repository, has a zoom-mcp runbook that treats the Zoom MCP server and the dedicated Zoom Docs MCP server separately. Each has its own expected tools and its own minimum OAuth scopes, which are the permissions that the access token must hold.

| | Zoom MCP server | Dedicated Zoom Docs server |
|---|---|---|
| Tools the client should see | `recordings_list`, `search_meetings`, `get_meeting_assets`, `get_recording_resource` | `create_file_with_content`, `get_file_content` |
| Number of minimum scopes | Five | Two |

**Scopes for Zoom MCP.** One scope, `ai_companion:read:search`, is for searching across Zoom Meeting, Zoom Chat and Zoom Doc. Two are about meetings: `meeting:read:search` for searching and viewing them, and `meeting:read:assets` for viewing a meeting's assets. The remaining two are about recordings: `cloud_recording:read:list_user_recordings` lists all of a user's cloud recordings, and `cloud_recording:read:content` reads recording content.

**Scopes for Zoom Docs MCP.** Creating a new file by import needs `docs:write:import`, and reading file content in Markdown format needs `docs:read:export`. Zoom Whiteboard falls under neither list, because its separate scope set is documented in `whiteboard/SKILL.md`.

**Confirming discovery.** Seeing the tools in the table is the runbook's test that tool discovery works. A client that exposes raw protocol inspection should also be able to run `tools/list` successfully.

**An error with a Docs example.** The message `Upstream API returned error status code: 400 ... invalid param` likely means that a bad parameter value was passed through to the underlying Zoom API. The fix is to correct that specific argument, and the runbook's example is `parent_id` when creating a document on the dedicated Docs server.